Beta headers on Claude Platform allow a developer to access experimental features and new model capabilities before they become part of the standard API. One example is `managed-agents-2026-04-01`, the header required for Claude Managed Agents webhooks, which notify an endpoint of major events without polling and are in beta on every model. A feature that lists a required beta header has not yet joined the standard API.